**Q: I only print the final result, so I can't tell whether Claude actually delegated or just answered by itself. How do I check?**

Watch the streamed messages. In the Claude Agent SDK, Claude invokes subagents through the Agent tool, so a delegation shows up as a `tool_use` content block whose `name` is `"Agent"`. The block's input has a `subagent_type` field that tells you which subagent was called. Before Claude Code v2.1.63 the block was named `"Task"`, so this TypeScript check, placed inside your `query()` message loop, accepts both:

```typescript
const msg = message as any;
for (const block of msg.message?.content ?? []) {
  if (block.type === "tool_use" && (block.name === "Task" || block.name === "Agent")) {
    console.log(`Subagent invoked: ${block.input.subagent_type}`);
  }
}
```